**Q: I added my first Claude Code hook, a formatter on `PostToolUse`, and it runs after everything Claude does, even file reads. Is that normal?**

Yes, if you left out the matcher. A hook in Claude Code is a user-defined shell command that runs at a specific point in its lifecycle, called an event. When a hook has no matcher, it fires on every occurrence of that event. For `PostToolUse`, that means your formatter follows every tool call instead of only the edits.

Add a `matcher` field to narrow it down. On `PostToolUse` the matcher filters on tool name, so `"matcher": "Edit|Write"` limits the formatter to calls of the `Edit` and `Write` tools. Other events match on other fields, and a few events, such as `Stop`, don't support matchers at all.